"Which secret does this box need?" asks a contractor who is wiring up a marina's berth-booking agent. The machine will run the availability lookup and send answers back to the agent, so he assumes it needs the marina's Claude API key.

It doesn't. The lookup is a custom tool, a tool run by your own code, and the machine is the worker host of a Claude Managed Agents (beta) self-hosted sandbox. The environment key authorizes posting custom tool results, so the API key stays off that host. With the Python SDK, read the key from `ANTHROPIC_ENVIRONMENT_KEY` and pass it as `auth_token`:

```python
import os
from anthropic import AsyncAnthropic

environment_key = os.environ["ANTHROPIC_ENVIRONMENT_KEY"]
client = AsyncAnthropic(auth_token=environment_key)
```

One platform differs: on Claude Models on Google Cloud (Anthropic managed), you write the worker yourself, and it uses Google Cloud credentials instead of the environment key.